**`allowed_domains` and `blocked_domains` inside `agent.tools`**

`allowed_domains` and `blocked_domains` are the domain filters on web tools in Claude Managed Agents (beta). They are per-tool settings within `agent.tools`, so a session update can revise them after the session has started, as long as the session is `idle` and no workflow run is open. From then on, the revised lists govern the remainder of that session, while the underlying agent keeps its own. Because a `tools` update replaces the whole array, include the other tool entries in the request too.